**Out of habit I was about to put my Claude API key inside the JSON body, alongside `model` and `messages`. Is that where it belongs?**

No. In a raw HTTP request to the Claude API, the key travels in a request header called `x-api-key`, and that header is what authenticates the call. With cURL, a convenient pattern is to export the key as an environment variable and let the shell substitute it into the header:

```bash
export ANTHROPIC_API_KEY="your-api-key"

curl https://api.anthropic.com/v1/messages \
  -H "Content-Type: application/json" \
  -H "x-api-key: $ANTHROPIC_API_KEY" \
  -H "anthropic-version: 2026-10-21" \
  -d '{"model":"claude-opus-5-6","max_tokens":16000,"messages":[{"role":"user","content":"Hello"}]}'
```

The body keeps only request fields such as `model`, `max_tokens` and `messages`. A key scoped to the whole organization also needs an `anthropic-workspace-id` header, except on Admin API requests, which refuse it.